A finance analyst finds a chat message that disagrees with a wiki page and asks which one a search should trust more. In Anthropic's enterprise-search plugin, the search-strategy skill answers with an authority hierarchy, an ordering of sources from most to least authoritative, and the ordering depends on the type of question.

For factual or policy questions:

```
Wiki/Official docs > Shared documents > Email announcements > Chat messages
```

For "what happened" or decision questions:

```
Meeting notes > Thread conclusions > Email confirmations > Chat messages
```

For status questions:

```
Task tracker > Recent chat > Status docs > Email updates
```

If the analyst's question concerns the expense policy, the wiki ranks first and chat messages last. If it concerns where a project stands, recent chat ranks second, behind only the task tracker and ahead of status docs and email updates.